# Cloud Identity as a broker for Claude Desktop on 3P

Google Cloud's Agent Platform (formerly Vertex AI) accepts access tokens only when Google has issued them. This constraint shapes in-app Google sign-in in Claude Desktop on 3P: the app opens Google's authorization endpoint every time, even in an organization that keeps its accounts elsewhere.

An organization can still have people authenticate against its own identity provider (IdP), whether Microsoft Entra ID, Okta, Ping or an in-house SAML IdP. The means is to place Cloud Identity in the middle as a broker. Sign-in begins at Google, and the user proves their identity to the corporate IdP in place of entering a Google password.

Brokering has two required parts and one optional part. The first concerns authentication. In the Google Admin console, the administrator sets up SSO with a third-party IdP and assigns the resulting SSO profile to the organizational unit of the Claude Desktop users. The second concerns the accounts themselves. Those users are provisioned into Cloud Identity so that IAM grants resolve to them. Provisioning can run over SCIM from the IdP or through Google Cloud Directory Sync.

The optional part shortens the path that users see. When the administrator sets `inferenceVertexOAuthLoginHint`, Google skips its own account chooser and routes straight to the IdP with the user's identity pre-filled.

Federation through Cloud Identity gives users Google identities that the IdP backs. An organization that prefers not to provision such identities uses a different approach, in-app Workforce Identity sign-in, in which users need no Google identity.